Patients' families use a hospital-visit scheduling chatbot that first untangles overlapping calendars and then fields quick "what time again?" questions. Its developer wants the later answers to take less work without discarding the prompt cache built up by the long opening exchange.

Per-message effort on the Messages API handles this. You append a `role: "system"` message with empty `content` and the new level in `output_config.effort`, and you leave the top-level value alone, so the cached prefix still matches:

```python
{"role": "system", "content": [], "output_config": {"effort": "low"}}
```

Before relying on it, check two conditions. The feature is in beta and needs the `mid-conversation-output-config-2026-07-01` beta value. It also works only on select models, and each platform has its own list: the Claude API supports ten models, while the Amazon Bedrock listing separate from `bedrock-runtime` supports three.